**Q: New to this. Where do I get a starting `values.yaml` for Anthropic's MCP tunnel chart?**

Pull the defaults from the chart itself. The Anthropic Helm chart for MCP tunnels (research preview on Claude Platform) is published in an OCI registry, and this command writes the default values for version 2.1.0 to a local file:

```bash
helm show values \
  oci://us-docker.pkg.dev/anthropic-public-registry/charts/mcp-tunnel \
  --version 2.1.0 > values.yaml
```

For an install with programmatic access, you then edit that file: fill in the `api.wif.*` keys with your federation rule ID and organization ID, and add an entry under `gateway.config.routes` for each MCP server that Claude should reach.